Preventing SSRF (server-side request forgery) is the reason an MCP Events server validates destination IPs for a client's callback URL. Other protections accompany that check: only `https` callback URLs are allowed, an endpoint is verified by the server ahead of the first delivery, and each delivery carries an HMAC signature following Standard Webhooks. Together these measures harden webhook delivery, the mode that clients of this Beta Model Context Protocol extension set up through `events/subscribe`.